Three kinds of material make up the context that agents can share across harnesses and with one another through Meko: the memory an agent builds, the conversations it has, and documents in a knowledge base. Joining those parts is not left to the user, by Meko's own account on its Claude marketplace listing, since the platform handles that in the background. Users work in natural language from the start, Meko says, and need not know SQL.